SciSpace is a research paper search plugin whose Claude marketplace listing spells out the work it is built for. That work includes literature reviews, systematic reviews and meta-analyses; background research for a thesis, dissertation or grant proposal; and checking what the evidence says on a clinical or scientific question. The listing describes SciSpace as useful for students, academics, clinicians and R&D teams.